A model call and a shell command take different routes when you host Claude Managed Agents yourself. The shell command, like any file tool, is run in your sandbox by a worker, which is an SDK worker or an `ant beta:worker` command that takes work from the server. The model call goes to your inference provider from the component that also serves the API, drives the agent loop, and stores agents, sessions, and session history. That component, which never runs shell or file tools, is the server, `cma-server`.